**When is it worth listing `code_execution` beside the web tools?**

*Two apps on the Claude API. One only answers questions from the web. The other also turns what it finds into Excel files. Which one needs the code execution tool?*

Only the second. With web search and web fetch versions dated `_20260209` or later, dynamic filtering (Claude 4.6 and later models running code to filter search results) is built in, so the question-answering app can leave `code_execution` out. Declare it when your application needs code execution for its own purposes, such as data analysis, file processing or visualization. The Excel app qualifies, and it must use `code_execution_20260120` or later, because the API rejects older versions alongside those web tools:

```json
{ "type": "code_execution_20260120", "name": "code_execution" }
```